**Comparison: general tools and document-specific tools in CREparser Deal Review**

The marketplace listing for CREparser Deal Review, a connector for Claude that reviews commercial real estate deal documents, names tools of two broad kinds. One kind handles documents and the account in general. The other is named for a particular type of document.

The general tools all begin with `cre_`, and there are eight of them. Two refer to uploads in their names (`cre_prepare_upload` and `cre_open_upload`), and two to reading (`cre_read_document` and `cre_read_pages`). The remaining four are `cre_search_text`, `cre_combine_pdfs`, `cre_delete` and `cre_account`.

Many of the document-specific tools come in show and validate pairs:

| Document type | Show tool | Validate tool |
|---|---|---|
| Offering memorandum (OM) | `om_show` | `om_validate` |
| Rent roll | `rentroll_show` | `rentroll_validate` |
| T12 operating statement | `t12_show` | `t12_validate` |
| Estoppel certificate | `estoppel_show` | `estoppel_validate` |
| CAM (common area maintenance) reconciliation | `cam_show` | `cam_validate` |

Alongside these pairs, the listing includes a `billing_validate` tool.

Whatever the document, the review closes with the user's judgment. Each item is approved or flagged by the person reviewing it, who can then export the results as a PDF report or a spreadsheet, or export the highlighted source.